Developers spread across time zones raise the question of whose calendar a daily Claude Code report follows. The answer is UTC, since all dates in the Claude Code Analytics API use it. A script that asks for "yesterday" should therefore compute the date in UTC and format it as YYYY-MM-DD, such as `2025-09-08`. That string denotes UTC midnight for the day and goes in the `starting_at` parameter.